**Q: Flutter package name for Zoom Video SDK? And how do I add it?**

The package is `flutter_zoom_videosdk`. The Flutter setup guide in the Video SDK skill of the Zoom plugin, a partner-built Claude plugin in Anthropic's knowledge-work-plugins repository on GitHub, installs it in two steps. First, list it under `dependencies`:

```yaml
dependencies:
  flutter_zoom_videosdk: ^<version>
```

Then fetch it:

```bash
flutter pub get
```

The guide leaves `<version>` as a placeholder for you to fill in. It also lists, among its core prerequisites, a Flutter and Dart toolchain that is compatible with the wrapper version, so check that against the version you choose.